A workout-plan generator on the Claude API has finished six hillclimb rounds, each trying one change and scoring it on an eval. For the write-up, the developer sketches a graph that sorts the versions from worst to best and extends a dotted line toward a hoped-for future score.

Neither idea fits Claude Platform's hillclimb workflow. On an extra results page, the static HTML page built beyond `report.html`, a chart is optional; the table of variants and the table of cases are the required layout. If a chart is drawn, it plots only what was tried each round, in order. The workout page can skip the graph, or show rounds one to six in sequence without the projection. The page loads nothing from the network, so a CDN charting script is not available for drawing it.